**Q: We use a custom base URL on an internal address like 10.20.0.5 for Claude Managed Agents. Do only the dispatcher's connections matter, or do the sandbox pods need to reach it too?**

The sandboxes need it too: they dial the Claude Managed Agents (CMA) server directly for every session. Because the `cma-sandboxes` Helm chart excludes private ranges such as 10/8 from sandbox egress, a server on a private address is blocked until you open it.

Name its location in `egress.cmaServer`. Use the `cidr` form for a private address outside the cluster, such as `10.20.0.5/32`, or the `pods` form (its `namespace` and `matchLabels`) for a server inside the cluster. With either one, `port` is the server's port. The chart then opens that path with a policy of its own, `cma-sandbox-to-server`.